# Worked Example: Rewriting a Meal Plan Prompt for Claude

This example comes from the Claude Academy course on Claude with Google Cloud's Vertex AI. It shows how much can change when only the opening line of a prompt is restructured.

**Starting point.** The weak prompt simply asked:

```
What should this person eat?
```

That sentence is a question. It names no deliverable, gives no time span, and mentions no constraint that the answer has to respect.

**The rewrite.** Made clear and direct, the opening became:

```
Generate a one-day meal plan for an athlete that meets their dietary restrictions.
```

**What Claude learns from the new line.** Three pieces of information arrive immediately:

| Information | Supplied by the rewritten line |
|---|---|
| Action to take | Generate |
| Thing to create | A meal plan |
| Key constraints | One day, for an athlete, meeting dietary restrictions |

**Measured outcome.** The prompt's evaluation score was 2.32 with the weak opening and 3.92 with the rewritten one. That substantial gain came just from restructuring the opening line. The two numbers describe this meal plan example specifically.

**Why one line had that much effect.** The first line is the most important part of an entire request to Claude, because everything that follows builds on the stage it sets. An opening such as "What should this person eat?" spends that position without defining the task, while the rewritten version uses it to state the action, the output and the limits in a single sentence.